Tidying the secrets manager of a used-car listing site, a developer finds an entry labelled "claude misc" and an empty entry labelled "admin key, fill in later". He wonders what the first one is and whether he can look the second one up.

The first has a clue in its value. A Console Admin API key, the credential programs use to manage a Claude Console organization, has a secret that starts with `sk-ant-admin01-`.

The second can't be looked up. The Claude Console shows the full secret only once, at the moment the key is created. Next time, whoever creates a key on the Admin keys page should copy the displayed secret right then and put it into the secrets manager before moving on.